`auto_renewal` and `termination_for_convenience` are two `classify` columns in the "M&A Diligence — Standard" schema of Anthropic's claude-for-legal tabular-review skill. The first records whether an agreement renews automatically and on what cycle: `none`, `annual`, `fixed_period` or `evergreen`. The second records who can terminate without cause: `none`, `either_party`, `target_only` or `counterparty_only`.

```yaml
    - id: termination_for_convenience
      label: "Termination for Convenience"
      type: classify
      options: [none, either_party, target_only, counterparty_only]
      prompt: "Can either party terminate without cause? Who?"
```